**Every week we translate our whole help-center archive with Claude, and results can arrive whenever. Should I open lots of parallel streams?**

Batch processing fits that job better. On Claude Platform, batch processing handles large volumes of requests asynchronously, and it's meant for cases where you don't need real-time responses. Streaming, enabled with `"stream": true` on a Messages API request, delivers a response incrementally as it's generated, which helps when someone is reading along. Your weekly archive translation has high volume and no one waiting on individual replies, which are the two conditions that point to batch processing.